**How much growth should a CI team plan for once agents are writing code? And does it matter if we buy instead of build?**

Sachin Malhotra's advice is to assume your architecture will be at a 25x load within two quarters, and he applies it whether a team builds or buys. He gave that recommendation to engineering teams in his September 14, 2026 article on scaling test impact analysis, the practice of selecting which tests run on each change, at Anthropic. The figure mirrors what he reported there: Anthropic's CI jobs increased 25x over a six month period. It is a planning assumption that he recommends, offered from his experience with that service.